Forwarding a file to non-attorneys outside the investigation team, cc'ing HR without scoping, or handing material to the business side are all examples of distribution beyond the privilege circle, and any of them can waive privilege over an entire investigation. The exposure exists because log entries, memo drafts, audience summaries and document notes take on the investigation's own privilege and confidentiality status. That warning comes from the internal-investigation skill in the employment-legal plugin, published in Anthropic's claude-for-legal GitHub repository.